Starting her first video call page for a yoga studio, Mei wants to know which notifications cover staying connected, tracking who is in class and handling video. The Zoom plugin for Claude has a quick reference table that sorts Zoom Video SDK for Web events by category, and three rows answer her:

- Session: `connection-change`
- Participants: `user-added`, `user-removed`, `user-updated`
- Video: `peer-video-state-change`, `video-capturing-change`, `video-dimension-change`, `video-active-change`

`connection-change` fires when the connection state changes. The participant events fire when people join, leave or have their properties change. The reference marks `peer-video-state-change` as critical, because it is the event to use for rendering and removing remote videos. Mei registers it with `client.on`:

```typescript
client.on('peer-video-state-change', (payload: {
  action: 'Start' | 'Stop';
  userId: number;
}) => {});
```